**Q: Wouldn't one catch-all line like "Can you verify those facts?" do the job for discernment-nudge? It covers everything.**

The skill rejects that exact line. Anthropic's discernment-nudge skill, in the anthropics/skills GitHub repository, has Claude end qualifying answers with a nudge of two or three follow-up questions that the user could send back. It cites "Can you verify those facts?" as an example of a generic prompt and says such prompts defeat the purpose, because "the value is in the specificity." Each question must instead point to something concrete in the answer that Claude just gave, such as a number, a named step or an assumption.